Bright Spots and Areas of Concern are two neighboring parts of the review that the metrics-review skill in Anthropic's Product Management plugin generates. Bright Spots reports what is going well: metrics beating targets, positive trends to sustain, and segments or features showing strong performance. Areas of Concern reports what needs attention: metrics missing targets or trending negatively, early warning signals before they become problems, and metrics where visibility or understanding is lacking.